Holding overall alpha at 0.05 across several efficacy looks calls for a group sequential design that spends alpha by the O'Brien-Fleming or Lan-DeMets method. Stopping for futility relies on conditional power dropping under a threshold the protocol chooses; 20% is only an example value. Safety review has no formal stopping boundary and rests on the Data and Safety Monitoring Board (DSMB) seeing unblinded data. These three methods are the ones written into Section 9.4.6 by the clinical-trial-protocol skill from Anthropic's anthropics/healthcare repository.